Anthropic's "The founder's playbook: Building an AI-native startup" is organized around the four core stages of the startup lifecycle: Idea, MVP, Launch, and Scale. It remaps those stages for what is possible in 2026. For each one, the playbook sets out the goals, the exit criteria, the common failure modes, and the AI-powered exercises that work at that stage.